**Q: All our LLM traffic goes through a proxy we run ourselves. Do I still set up Google credentials in Claude Desktop on 3P?**

No. An organization that already operates an LLM proxy configures the gateway provider in Claude Desktop on 3P instead of pointing the app at Google Cloud's Agent Platform (formerly Vertex AI). In that arrangement your proxy is the component that holds the Google Cloud credentials, and the app authenticates only to the proxy. There is no per-device prerequisite, unlike a service-account key file or a credential helper executable, which must exist on each machine. Per-user identity is handled at your gateway, so that is where to look for which user made a request.